**We run on Claude Platform on AWS. Do I delete a skill version with the usual bearer API key against api.anthropic.com?**

The AWS example looks different. It calls a regional AWS host, signs the request with AWS Signature Version 4 (SigV4) using your AWS credentials, and names the workspace in the `anthropic-workspace-id` header. For the beta Delete Skill Version endpoint:

```bash
curl https://aws-external-anthropic.$AWS_REGION.api.aws/v1/skills/$SKILL_ID/versions/$VERSION \
    -X DELETE \
    -H 'anthropic-version: 2026-10-21' \
    --aws-sigv4 "aws:amz:$AWS_REGION:aws-external-anthropic" \
    --user "$AWS_ACCESS_KEY_ID:$AWS_SECRET_ACCESS_KEY" \
    -H "x-amz-security-token: $AWS_SESSION_TOKEN" \
    -H "anthropic-workspace-id: $ANTHROPIC_AWS_WORKSPACE_ID"
```

The region appears twice, in the hostname and in the `--aws-sigv4` string. The access key and secret go in `--user`, and the session token goes in `x-amz-security-token`.